`system.message` suits context that should keep shaping a Claude Managed Agents agent from the moment it is sent. Its content takes effect for the accompanying turn and stays in effect for all subsequent turns. Typical uses are a different persona, revised constraints, or context fetched at runtime. The event is model-gated, and it appends to the session's system context without replacing the top-level system prompt from the agent definition.